# Who does what: Claude, your application and the API in browser use

Three parties share the work when a Messages API request includes the browser use tool (`browser_toolset_20260801`). Claude issues calls, your application runs them in its own browser, and the API converts the `browser_state` content block, your structured report of open tabs, into text.

| Job | Owner |
| --- | --- |
| Knowing which tabs exist | Application |
| Assigning `tab_id` values | Application |
| Addressing a tab by `tab_id` | Claude |
| Rendering `tabs` and download entries as text | API |
| Sanitizing tab URLs | Application |
| Escaping quotes and backslashes in titles | API |
| Producing console and network lines | Application |

**Identifiers.** Any stable string serves, whether a counter or the automation library's page identifier. Don't hand an identifier to a new tab while an earlier result still shows it as open.

**Confirmation text.** Claude never receives the block itself. For a successful `switch_tab` or `close_tab`, the API takes the call's `input.tab_id` and writes `Switched to tab {tab_id}` or `Closed tab {tab_id}`. For `new_tab` it uses the entry marked `active: true`: `Created new tab with tab_id: {tab_id}, URL: {url}. It is now the current tab.`

**Page-supplied strings.** Titles and URLs come from the page and can carry prompt injection. URLs pass through verbatim, so clean them first. A title that you escape yourself arrives double-escaped, although truncating or dropping a suspicious title remains worthwhile.

**Logs.** Once enabled through `configs`, the optional members `read_console` and `read_network` return text with a line for each entry gathered since the tab's previous read. Console lines are logs, warnings, or errors. Network lines state method, URL, status, MIME type, and timing.